**Q: I inherited a Claude Managed Agents deployment and want to see what its sessions start out with. Which Terraform attributes should I look at?**

A: Four read-only attributes of the `anthropic_beta_deployment` data source in the Anthropic Terraform provider cover this:

- `environment_id` is the ID of the environment where sessions run.
- `vault_ids` lists the vaults supplying stored credentials for sessions created from the deployment.
- `initial_events` holds the events sent to each session immediately after creation.
- `resources` holds the resources attached to sessions created from the deployment.

Note that `resources` echoes the input minus write-only credentials, so those credentials don't come back when you read it.